**Q: My remote MCP server just takes an API key. Is that Enterprise-only in Claude, and does every user have to paste the key?**

A: It isn't limited to Enterprise. The `static_headers` type sends a fixed API key or bearer token as a request header on every call, and custom connectors can use it on Free, Pro, Max, Ultra, Team, and Enterprise plans. The person who adds the connector enters the credential a single time. On Team and Enterprise plans, an Owner adds the connector and enters the credential for the whole organization, so all members' requests carry that same key. Use OAuth instead if your tools must act as each individual user.